**`axScreenReader` and `CLAUDE_AX_SCREEN_READER`: which settings count**

`axScreenReader` is a Claude Code setting, and `CLAUDE_AX_SCREEN_READER` is a variable that can be placed in the `env` block of a settings file. Both apply only when they come from user settings, managed settings or settings passed with `--settings`. The release notes for Claude Code 2.1.307 (October 21, 2026) recorded this change and stated that it had been in effect since version 2.1.305.